A chatbot handles first-line support for an IoT device fuzzing lab, and its maintainer needs a canned answer for customers who write, "Anthropic's page says **Admin access needed**."

The message comes from the Verification Portal, reached through a Claude Platform enrollment link that connects a customer's user profile to their Anthropic organization. Linking is reserved for admins and owners of the selected organization. Anyone with a lesser role sees this message and can't complete the link.

The answer should offer two paths. A person who is an admin or owner in another Anthropic organization can switch to that one in the portal. Otherwise, an admin or owner of their Anthropic organization has to open the link. Links last about an hour, so the bot can add that the lab will create a new one if the handoff takes longer.